Adopting the browser use tool, which lets Claude navigate, read, and interact with webpages in a browser your application runs, can follow any of three routes. The Python and TypeScript SDKs have a browser toolset class, currently in beta. A partner's integration is another place to begin. You can also handle the member tool calls, the individual actions such as `navigate` and `read_page`, in code of your own.